**Q: What do I see when the Small Business plugin's review-reputation skill asks me to approve a reply?**

Anthropic's skill presents each draft alongside the review it answers, so you judge the two together. Its template shows the star rating, platform, date, reviewer and review text, then the draft and a closing question:

```
★☆☆☆☆  Google · Jul 12 · Dana R.
"Waited nine days for a part and had to call three times to get an update."

Draft reply:
  Nine days for a blower motor is too long, and you shouldn't have had to
  chase us for updates. We've changed how we order parts so this doesn't
  repeat. Call me directly at 555-0142 and I'll make the wait right. — Ray

Post this, edit it, or skip it?
```

The last line gives you three choices for that draft: post, edit or skip.